**Q: New to Claude Code. What do I actually type to have a separate agent critique a change?**

Ask for a subagent review, name what to compare the change against, and say what counts as a finding. This uses Claude Code's adversarial review step, in which a fresh subagent that did not build the work inspects it. Claude Academy gives this example for a rate limiter change:

```text
Use a subagent to review the rate limiter diff against PLAN.md. Check that every requirement is implemented, the listed edge cases have tests, and nothing outside the task's scope changed. Report gaps, not style preferences.
```

The prompt sets three checks: requirements implemented, edge cases tested, and scope respected. Its last sentence keeps the reviewer on real omissions. Swap in your own diff and plan file.